**Do I zip my plugin folder or send the files separately?**

*First time releasing an update to our Claude Enterprise plugin by API, and I'm unsure how the folder structure survives the upload.*

Either way works. Create Plugin Version in the Claude Plugins API (`POST /v1/organizations/plugins/{plugin_id}/versions`) takes the same `multipart/form-data` body as creating a Plugin. You can send one part per file and set each part's filename to that file's path inside the Plugin, such as `skills/review-pr/SKILL.md`; the filename is what carries the structure. Or you can send a single `.zip` or `.plugin` archive that holds all the files. Parts are named `files[]` in both cases, and the upload must contain `.claude-plugin/plugin.json`. A single file part in cURL:

```bash
-F 'files[]=@SKILL.md;filename=skills/review-pr/SKILL.md'
```